A teammate asked to check which Claude accounts have a lasting link to the team's app, through signing in with Claude (beta), looks at two Claude Console tabs: **Overview** and **User events**. Both show these links, known as sign-in connections, and both are reached by opening the app from `https://platform.claude.com/customers/oauth-apps`, the OAuth apps page. The teammate needs the Admin role to do this.